**Q: Doesn't `'off'` mean completely silent? My test run still prints a line about a deprecated `thinking` setting from the Anthropic client.**

In the Anthropic TypeScript SDK, `'off'` shows no log messages, but deprecation warnings are outside that rule. They can appear at any log level, including this one:

```typescript
const client = new Anthropic({ logLevel: "off" });
```

The route they take matters as well. When the SDK warns about a deprecated model or a deprecated `thinking` setting, it calls `console.warn`. Supplying your own logger through the `logger` client option doesn't redirect those two warnings, so they reach the console and not the custom logger.

The line in your test output therefore isn't a sign that the level was ignored. It says that a request uses a `thinking` setting that has been deprecated.